**How do I replace the Inference hooks signing secret, and can I look it up again later?**

On your Claude Enterprise organization's Inference hooks settings page, click **Rotate secret** under **Request signing**. If no secret exists yet, that button reads **Generate secret** and creates the first one. Your AI security server uses this secret to verify signed requests.

Copy the new value right away, because it is revealed once, and the old secret can no longer be retrieved. Rotation is an immediate cutover with no overlap period, and no request is ever signed with both secrets. Even so, requests signed with the previous secret can still arrive briefly after rotation, so your server must handle that switchover.